**Q: I'm an admin and don't usually log in to our runner machines. Can I tell from claude.ai whether our Claude Code self-hosted runner is stuck in a restart loop?**

Yes, the environment's activity view shows it:

1. Go to the **Cloud environments** page at claude.ai/admin-settings/cloud-environments.
2. Open the environment.
3. Select **Activity**, then the **Runners** view.

If new runners keep appearing there and none of them picks up work, your supervisor (the tool that relaunches the runner process, such as Kubernetes, Docker or systemd) is restarting the runner. Don't rely on the status alone: the page can read **Healthy** while no runner is picking up work, because some startup steps run after a runner registers. The runner's last `[runner:fatal]` or `error:` line gives the reason for the exits. Self-hosted environments are in public beta for Team and Enterprise plans.